**New to cost work on the Claude API. Why not start editing code right away and see what the bill does?**

Size the options first. For each lever your token profile makes applicable, such as caching, batching or input trimming, work out a savings ceiling (the most it could save) before touching code, then order the shortlist by it. How you state each size depends on your evidence, because an estimate and a measurement must not look the same in a report:

- Usage and cost reports: a dollar range labeled `measured`.
- App-side `usage` logs or a reported bill total: a percentage of the current bill.
- A code read only: relative buckets, with no specific figures.

The ranking reflects savings ceiling, not application order; free wins are still applied before tradeoffs such as effort or model changes.